Over lunch, two developers of a houseplant-care app argue about what Claude Platform keeps after a request that fixes the reply's shape. One guesses the whole exchange is cached. The other guesses nothing is.

Under Zero Data Retention (ZDR), neither guess is accurate. Structured outputs have "qualified" ZDR eligibility, and restrictions apply to Covered Models. The prompts are not stored, and neither are Claude's outputs. The one item that is cached is the JSON schema, for up to 24 hours since its last use. In their app, that means the field definitions sent in `output_config.format` are cached, while a user's question about a drooping fern and Claude's answer are not stored.

Their watering-reminder tool is marked `strict: true`, and the same terms cover it. Strict tool use runs through the same grammar pipeline as JSON outputs, which is why one rule applies to both.